"Within-category confusion" is a metric mismatch described in the Optimization Function Selection reference of the scientific-problem-selection skill in Anthropic's bio-research plugin. Basic science is scored on two axes, how much was learned and how general the object of study is. The confusion occurs when work is specific but deep and reviewers want broad generality, thinking both axes are required rather than either/or. The solution is to acknowledge explicitly: "While this may not be universal, the depth of mechanistic insight scores highly on the learning axis."